The error dashboard for a moving company's quote assistant labels every 404 as "bad URL". After a model change, that label lights up, yet the address in the logs is the same one that worked an hour earlier.

On Claude Models on Google Cloud (Anthropic managed), a 404 `not_found_error` is also the response when a request names a model that your Anthropic organization has no access to. That organization is the one created for your Google Cloud project during setup, separate from any other your company has. The developer should look at the `model` value, keeping in mind that Claude Mythos 5.2, 5.1 and 5 have limited availability.

A missing IAM permission looks different: Google Cloud returns HTTP 403 for that. The dashboard can label the two cases separately.